Per-tool exceptions to the built-in toolset of Claude Managed Agents (beta) are written one entry per tool. An entry points at its tool through `name`, for example `grep`, and may repeat that value in `type`, which is optional. It can turn the tool off or override its settings. These entries are collected in an array on `agent_toolset_20260401` called `configs`; C# and Go developers see it as `Configs`.

```json
{
  "type": "agent_toolset_20260401",
  "configs": [{ "name": "grep", "enabled": false }]
}
```